# Questions about what srt-proxy tells its decider

`srt-proxy` is Anthropic Sandbox Runtime's HTTP proxy run on its own. The decider is a separate process that approves or refuses its requests over protocol version 1.

**How are messages delimited?** Each is a frame: a length in 4 big-endian bytes, then exactly that many bytes forming one UTF-8 JSON object named by its `t` field. Frames stop at 1 MiB. Only `body`, which packs up to 32 MiB of request body as base64, may be larger, up to 44,739,302 bytes (about 42.7 MiB).

**Who speaks first?** The proxy does, with exactly `{ "t": "hello", "proto": 1 }`. The decider's hello returns the same version with `allowedDomains` and `deniedDomains` and carries nothing else.

**Does the decider see every CONNECT?** No. One aimed at a host outside those lists, or on the denied list, is refused with 403 unasked. Entries may be lower-case DNS names, IP literals or `*.` wildcards of two labels or more, each with an optional `:port`.

**What does a request look like?**

```json
{
  "t": "req",
  "id": 7,
  "method": "POST",
  "host": "api.example.com",
  "port": 443,
  "hostHeader": "api.example.com",
  "sni": "api.example.com",
  "path": "/v1/things",
  "query": "limit=10",
  "headers": { "content-type": ["application/json"], "accept": ["*/*"] }
}
```

Ids begin at 1 and strictly increase. The proxy waits for a verdict of `allow`, `deny` or `need_body`.

**Which fields are normalized?** `host` and `port`, taken from the CONNECT target or from the absolute URI on the plain path, are lower-case with no trailing dot. `headers` uses lower-case names, keeps values in order and holds `Host` apart, and `hostHeader` is present when the client sent it. By contrast, `path` and `query` keep the client's spelling, with dot segments and percent escapes unresolved, and `query` is absent when there is none.

**Why does spelling matter?** Exact matching refuses odd spellings. A prefix rule for `/public/` also matches `/public/../admin`, which the upstream may resolve, so the decider itself must refuse `..` and `%2e%2e`.